**The Product Management plugin is optional for a competitive teardown**

The Product Management plugin gives Claude Cowork skills such as `/competitive-brief`, but a competitive teardown does not depend on it. If an admin manages plugins and Product Management is not available yet, skip the step of adding it. A plain prompt that names the competitors, lists what to browse and asks for a feature and positioning matrix works without the plugin.